"I switched it on explicitly, and the memory folder still isn't being used," a build engineer tells a colleague. His scripts launch Claude Code with `--bare`, and his settings file contains this:

```json
{
  "autoMemoryEnabled": true
}
```

In Claude Code, `true` for `autoMemoryEnabled` means the same as leaving the key unset. It does not force auto memory, the directory Claude reads from and writes to, to stay on. Anything that outranks the key can still turn it off for the session, such as `--bare`, safe mode or the `CLAUDE_CODE_DISABLE_AUTO_MEMORY` environment variable. He should therefore check his launch flags and environment instead of the settings file.

The environment variable deserves a close look, since it takes precedence over the key for one session in either direction, overriding `false` as well as `true`.